Rahul's LLM gateway keeps a cache keyed on the opening portion of each Claude Code conversation. Stale entries pile up, so he clears them with a nightly job and would prefer a precise signal.

The `x-claude-code-context-compacted` gateway hint header provides one. Compaction is the step where a conversation gets summarized. The header appears once, on the first main-conversation request after a compaction, and its value is the trigger: `auto`, `manual`, or `reactive`, the same values as `x-claude-code-compaction`.

```http
x-claude-code-context-compacted: manual
```

Its arrival means the conversation prefix before this request is no longer used, so a cache keyed on that prefix can be dropped. Because it is sent only once, Rahul evicts the entry on that request. He needs Claude Code v2.1.273 or later and, at his custom base URL, `CLAUDE_CODE_GATEWAY_HINT_HEADERS=1`.